**I'm mocking up an MCP App for Claude and need the literal values behind the small, medium and large shadows. They're each one shadow with a bigger blur, right?**

Not quite. In Claude's style variables for MCP Apps, each of those three tokens combines two comma-separated shadow layers:

| Token | Value |
| :- | :- |
| `shadow-sm` | `0 1px 3px 0 rgba(0, 0, 0, 0.1), 0 1px 2px -1px rgba(0, 0, 0, 0.1)` |
| `shadow-md` | `0 4px 6px -1px rgba(0, 0, 0, 0.1), 0 2px 4px -2px rgba(0, 0, 0, 0.1)` |
| `shadow-lg` | `0 10px 15px -3px rgba(0, 0, 0, 0.1), 0 4px 6px -4px rgba(0, 0, 0, 0.1)` |

Every layer is black at 0.1 alpha. The host client delivers these tokens as CSS custom properties, so the app's stylesheet can reference them by name, as in `var(--shadow-sm)`.